**Comparison: where `+`, `-` and `~` appear in html-plan**

The line-based blocks of the html-plan plugin share a convention. A line that starts with `+` is added or proposed, one that starts with `-` is removed, and one that starts with `~` is changed. Two elements show how these signs take different roles on a plan page.

| | `doc-changes` | `doc-machine` |
|---|---|---|
| Purpose | Shows the size of the proposed change | Draws a lifecycle with the screen for each state |
| Written as | Attributes `new`, `changed`, `deleted` | Lines of text |
| What the signs apply to | Files only | `+` and `-` work on arrows only |
| What to omit | Attributes that are zero, and the number of decisions | All marks, if the whole machine is new |

The `doc-changes` element belongs in the `<header>`, after the `h1`:

```html
<doc-changes new="5" changed="4" deleted="1"></doc-changes>
```

It displays "Proposed · 10 files · +5 new · ~4 changed · −1 deleted". The decision count stays out of it because the page counts decisions itself.

In a `doc-machine`, a line such as `machine msg initial scheduled` opens the definition, states take the form `state id [final]  # one short sentence`, and arrows take the form `from -event-> to : label`. A `+` is for an arrow that hangs on a decision:

```
+ failed  -retry->  sending   : retry ×3
```

That arrow shows `retry ×3`; an arrow with no label shows its event name instead. Labels should therefore be a key, a code or two words. A machine should have no more than 8 states, and the pack step, which builds the single-file page, refuses states that cannot be reached and dead ends that are not `final`.